**Redact a Memory Version (Claude API on Amazon Bedrock, beta)**

Redact a Memory Version is a beta endpoint of the Claude API on Amazon Bedrock. It redacts one memory version, meaning a single entry in the change history of a memory kept in a memory store. The endpoint uses the POST method, and its path identifies the store first and then the version:

```
POST /anthropic/v1/memory_stores/{memory_store_id}/memory_versions/{memory_version_id}/redact
```

Each call targets exactly the version named in the path.